**Question:** Can **Failure handling** be stricter for uploads than for prompts? I expected a separate set of settings for files.

**Answer:** There is one **Failure handling** setting for both. File checks, in beta for Claude Enterprise, use three things in common with Inference hooks prompt checks: the endpoint of your AI security server, the signing secret, and **Failure handling**, which decides what happens when your server doesn't answer. In practice, the endpoint that handles your prompt checks also receives file frames (the requests that describe files uploaded on claude.ai), and the failure behavior you pick governs both kinds of check.